**I look after a small utility that a lot of things rely on behind the scenes, but I miss the listed thresholds. A friend says I can still apply to the Claude for Open Source Program. True?**

Your friend is right. Anthropic lists five categories of people who should apply: maintainers and library authors, core contributors, active contributors, community builders, and maintainers of critical infrastructure. It then addresses people who don't quite fit: "If you maintain something the ecosystem quietly depends on, apply anyway and tell us about it." So describe your utility when you apply. This is an invitation to apply for the 6 months of free Claude Max 20x, and it is aimed at maintainers in your position.